The `/rsa` workflow that Anthropic growth marketer Austin Lau built in Claude Code for Google responsive search ads ends by producing a CSV file. That file contains the relevant campaign and ad group columns, along with 15 headlines and 4 descriptions per ad. It is ready to upload directly into Google Ads, but only after it undergoes manual review.